Dealer.com managed services, part of Cox Automotive, uses Claude to create blog posts and landing pages for dealer websites, optimized for SEO (search engine optimization). Producing this content manually previously took multiple days. Anthropic's case study says that the generated content maintains each dealership's unique voice, can be tailored for specific audiences, and draws on Cox Automotive's vehicle knowledge for technical accuracy.